A harness that strips all `thinking` blocks before resending history gives the Claude API's preserved-thinking check nothing to validate, even on a model that has the check, such as Claude Mythos 5.2. The first two requests of a conversation are commonly in the same position. Whatever result a diff prints for such a pair, match or mismatch, is no evidence about preserved thinking. The Python script `prefix_diff.py` exposes the situation with a count: a 0 on the line `replayed thinking blocks in the later request: N`.